**My Python script dies with `AttributeError: 'Beta' object has no attribute 'prompt_caching'`. Do I have to ask Anthropic for beta access to caching?**

Beta access isn't the issue; the method path is. This error typically appears after an SDK upgrade, or when code was taken from an outdated example. In the Python SDK for the Claude API, prompt caching (reusing a cached prompt prefix across requests) is available on `client.messages`, with no beta prefix. Look in your script for this call:

```python
client.beta.prompt_caching.messages.create(**params)
```

Remove the `beta.prompt_caching` part, which leaves the standard Messages method:

```python
client.messages.create(**params)
```

On the Messages API, caching is still something you opt in to, so the request needs `cache_control`, either at the top level or on blocks.